**Q: Once the user finishes checkout I want Claude to lose access to my `apply_coupon` tool. I assume I just drop it from `tools` on the next call?**

Don't edit the array. Under the Claude API beta `inline-tools-2026-09-15`, `tools` stays exactly as the first request sent it for the whole conversation. To withdraw `apply_coupon`, append a `role: "system"` message containing a `tool_removal` block that names the tool by reference, meaning it points at the tool rather than carrying a definition.

The reason is preserved thinking: a replayed `thinking` block verifies only when what came before it is unchanged. Appending the removal leaves everything already sent in place, so earlier thinking still verifies. One placement rule applies: a tool change cannot come directly after a paused assistant turn.